**Q: Since a sign-out hits the person's entire Claude account, one call should cover both our subsidiaries' organizations, right?**

For sessions and trusted devices, yes. For OAuth tokens, the credentials that apps such as Claude Code hold, no. The Claude Enterprise Admin API endpoint `POST /v1/organizations/users/{user_id}/sign_out` (beta) ends only the tokens issued for the organization that sends the request, and the other subsidiary's tokens go on working.

Send the request twice, once per organization, each time with that organization's own `write:members` key. You can reuse the path unchanged, because the person's `id` is identical in every organization. Tokens issued to the person's account and not to an organization survive both calls.